Justin Wexler, President of Netomi, argued that sometimes a sale is a bad thing, while granting that this might seem counterintuitive. The brand wins the moment, he said, but if the customer returns the product and calls support, they might swear off the whole brand. He said digital teams can now direct how the enterprise's collective judgment shapes millions of individual customer relationships, with customer lifetime value as the main objective.